Samuel's script waits for an agent's financial model to finish being graded, then emails the finance lead. It only stops on a pass, so on some nights it waits forever for a grading round that never comes.

In the Claude API's Managed Agents beta, each grading cycle ends with a `span.outcome_evaluation_end` event, and its `result` says whether another follows. Only `needs_revision`, meaning criteria were not met, leads to a further cycle. The other four are terminal:

- `satisfied`: criteria met, and the session goes idle.
- `max_iterations_reached`: the evaluation budget is exhausted with criteria still unmet. One final acknowledgment turn follows before the session goes idle, but no further evaluation runs.
- `failed`: the grader determined the rubric does not apply to the deliverables.
- `interrupted`: the user sent an interrupt during evaluation.

Samuel's loop should keep waiting on `needs_revision` and exit on these four.